When a colleague announces "first hire in [country]", mentions an "expansion to [country]", or says "we're hiring in [country]", a company is moving into a new country and needs to start planning for it. Anthropic's claude-for-legal repository lists those three phrasings as the cues for a specific skill in its employment-legal plugin. That skill is `expansion-kickoff`, which kicks off international expansion planning for the named country.